**Troubleshooting: "Why Can't I Propose an MCP Governance Amendment, and Why Is the Window So Short?"**

**Symptom 1:** A maintainer of the Model Context Protocol (MCP) project wants to submit a change to the governance structure and is told they cannot.

**Explanation:** Under SEP-2085, created 2025-12-05, only Lead Maintainers may propose governance amendments. Opening proposals to any maintainer was considered during the SEP's design and not adopted, because it risked destabilizing governance. Restricting the right was the chosen balance between a stable structure and one that can still change. A proposal takes effect only with approval from two-thirds of all Core Maintainers.

**Symptom 2:** A community member expects about a month to respond to a proposed amendment and finds the required period is much shorter.

**Explanation:** SEP-2085 sets a minimum comment period of five days before voting. Longer periods such as 30 days were looked at and found excessive, given that the Core Maintainers already hold bi-weekly meetings. Five days was picked because it covers at least one meeting cycle and still allows timely decisions.

**Where the rule was to be written:** SEP-2085 specified that, on acceptance, the Amendment section would be added to `docs/community/governance.mdx` together with a Succession section, placed between "Lead Maintainers (BDFL)" and "Decision Process". SEP-2085 itself is a Final, historical record and does not reflect later changes.